`agent-{agentId}.meta.json` files let you find the agent ID that belongs to a Claude Code subagent's name. Look for the name in these files under `~/.claude/projects/{project}/{sessionId}/subagents/`. Give Claude the ID when it can't message the subagent by name after you restart Claude Code and resume the session. After one message by ID, the name works again, unless a newer agent has taken it. Subagents that launched as agent team teammates follow the agent team limitations instead.